Pick the test machine by what its browser can load. During OAuth sign-in to an MCP server behind a Claude Enterprise MCP tunnel, Claude calls the metadata, the token endpoint, and any dynamic client registration endpoint, but the browser opens the sign-in page itself. When that page is public, the device needs no corporate network to load it. When it lives on a corporate network, for instance at `https://sso.example.corp/authorize`, the device has to be on that network. The URL that the device must reach is the authorization endpoint.